**What Claude gets back from page-context code in browser use**

The final expression's value, converted to text, is the result Claude receives when your application runs a snippet of JavaScript inside a webpage on its behalf. The code arrives in a `text` parameter and executes in the context of the page. Claude isn't offered this ability by default in the Claude API's browser use tool, `browser_toolset_20260801`, and the security guidance is to leave it turned off unless the task calls for it, because web pages can contain text written to manipulate Claude. The member is named `javascript_exec`.